An administrator who sets up GitHub Enterprise for Claude Code cloud sessions needs to know whether the sessions themselves will be able to connect. The release of October 30, 2026, version 2.1.314, added a second check that connected just as cloud sessions do and warned if that attempt did not succeed. The check became part of Test connection for GitHub Enterprise in admin settings.